A model such as Claude can be adapted to a particular domain without being retrained, by supplying context about that domain directly in the prompt. This approach is prompt engineering, and the ease of domain adaptation is a main reason to choose it over fine-tuning. The point comes from a reference answer in the evaluation set of the Claude Cookbook's guide to retrieval augmented generation (RAG), published July 2, 2024.